IAM permissions decide who may call Claude Models on Google Cloud (Anthropic managed), and they are granted through IAM roles. Google Cloud enforces them at its gateway, `claude.googleapis.com`, which works in three steps:

1. It checks the caller's Google Cloud credentials.
2. It checks that the caller holds the permission the request needs, and Google Cloud returns an HTTP 403 error if not.
3. It forwards the request to Anthropic.

Validating the request is Anthropic's job, and it happens after the forwarding step.